Where a request originates can matter to the beta Claude Tag API, which serves Claude Enterprise organizations. A call made inside a Claude sandbox that has restricted network access can be refused without any error code, and running it from outside the sandbox is the remedy. A refusal that does include a code points to something else: the wrong kind of key, a key missing a needed scope, or a change the organization isn't able to make. Both cases arrive with the status `403`.